**`mode: observe` and Claude Approvals classifier tools**

Observe mode narrows what a classifier run can do. From the `tools` list in the classifier's `def.yml`, a run keeps only `findings` and `code`. Approvals can also list new findings in the comment that explains its verdict, in place of new review threads. This holds while the policy file says `mode: observe`, or while every rule that names the classifier and matches a changed file says so. Claude Approvals is in public beta for Team and Enterprise plans.

```yaml
mode: observe
```